Designing a GraphQL schema, optimizing queries and following GraphQL best practices are three topics that one Claude marketplace plugin lists as within its scope. That claim comes from the plugin's own listing, which describes a collection of agent skills for AI coding agents working with Apollo GraphQL tools and technologies. The plugin is written for Claude Code and is called Apollo Skills.